Content from a past chat or task can reach the organization's inference provider even though the search for it happens on the user's device. The reason is that anything Claude reads joins the current conversation, which is sent to that provider. This applies to searching earlier chats and tasks, a capability of Claude Desktop on third-party (3P) that requires Claude Desktop 19.56994.0 or later.